Owen wrote a test that swaps an agent's GitHub credential and then looks for the new token in the reply to confirm success. He's unsure whether that assertion is reasonable.

The example 200 response of the Claude API's Update Session Resource endpoint (Managed Agents beta, `POST /v1/sessions/{session_id}/resources/{resource_id}`) describes the repository resource and does not include the authorization token:

```json
{
  "id": "sesrsc_011CZkZCKr6eXym1gWMPdQiu",
  "created_at": "2026-03-15T10:00:00Z",
  "mount_path": "/workspace/example-repo",
  "type": "github_repository",
  "updated_at": "2026-03-15T10:00:00Z",
  "url": "https://github.com/example-org/example-repo",
  "checkout": {
    "name": "main",
    "type": "branch"
  }
}
```

The fields shown are `id`, the two timestamps, `mount_path`, `type`, the repository `url`, and a `checkout` object naming the branch. Owen's test is better off checking the 200 status, the `id` and `type` being `github_repository`, which is currently the only resource type supporting token rotation.